**I want to lock Claude Sonnet 4.6 to an exact snapshot, but all I can find is `claude-sonnet-4-6`. Where's the long version with the date?**

You already have the exact snapshot. For the Claude 4.6 generation and later, the dateless ID is the canonical model ID for the release and maps to one fixed model snapshot. It is not an alias, and it doesn't route to whichever version is newest or performs best.

The confusion is common because `claude-sonnet-4-6` resembles older Claude API aliases such as `claude-haiku-4-5`, which points to the most recent dated snapshot for its minor version. The resemblance is only in the spelling. Put `claude-sonnet-4-6` in your request and the model is pinned.